Before a Monday onboarding session, an IT coordinator at a publishing house is drafting a checklist of what new engineers need so that Claude Code can work through the company's Google Cloud project.

The company uses Claude Models on Google Cloud (Anthropic managed), the Claude API that Anthropic runs behind a customer's Google Cloud project. Her checklist should cover:

- Claude Code v2.1.307 or later
- a Google Cloud project whose account setup for the offering is finished
- the project ID
- the workspace ID, recognizable by its `wrkspc_` prefix
- the `roles/claude.user` IAM role on the project for every account that runs Claude Code

The gcloud CLI belongs on the list only for people signing in with a Google account. Anything that authenticates with a service account key file does not need it.